**Experienced backend dev, first LLM project. My instinct is to start writing prompts and iterate. Any groundwork for a Claude support chatbot that I'd regret skipping?**

Anthropic's customer support agent guide puts planning ahead of building, and three early steps matter here.

First, decide whether Claude fits your support workload, using indicators such as repetitive query volume or a 24/7 availability requirement. Second, outline an ideal chat interaction that defines how and when you expect customers to interact with Claude; this outline helps determine your solution's technical requirements. Third, break that interaction into its unique tasks. The task list is what lets you prompt and evaluate Claude for every task, so prompts written before it exists may miss parts of the job.